**Q: SSO login to Claude Desktop on 3P completes fine, then the gateway refuses every request. We use LiteLLM. Ideas?**

When sign-in succeeds in Claude Desktop on third-party (3P) but the LLM gateway turns requests away, compare what the gateway validates with the token it receives. Three things need checking: the audience, the issuer and the keys.

LiteLLM adds one more cause. It rejects any user who has no LiteLLM user record, so a person can sign in through your identity provider and still be refused at the gateway. Creating user records in LiteLLM is part of the single sign-on setup for the gateway, so confirm that the affected user has one.